Halfway through a vendor contract, a reviewer on Anthropic's legal team reaches a clause that looks unusual. He wants to know whether the wording is acceptable to the company, and he would prefer not to leave the document to find out.

Anthropic's legal team configured Claude to work inside Google Docs as part of its contract redlining workflow, which compares contract versions and recommends language. Claude comments with suggested edits in real time. Because it works in the document itself, the reviewer can ask there whether a piece of language meets the company's standard and get an immediate answer.

In the same workflow, Claude recommends language from Anthropic's commercial playbook. The edits arrive as suggestions in comments, and a lawyer reviews the work before it moves downstream.